**Lab: observing memory permissions from inside a Python sandbox**

This exercise uses Claude Managed Agents (beta) with a self-hosted, per-session container. Attach two memory stores to the session, one writable and one with `access: "read_only"`.

**Setup.** The entrypoint imports `EnvironmentWorker` from `anthropic.lib.environments` and runs `handle_item()` as a cancellable task. `AsyncAnthropic()` receives no credential, since the worker relies on the work secret.

```python
import asyncio, contextlib, signal
from anthropic import AsyncAnthropic
from anthropic.lib.environments import EnvironmentWorker


async def main() -> None:
    async with AsyncAnthropic() as client:
        worker = EnvironmentWorker(client, workdir="/workspace")
        task = asyncio.create_task(worker.handle_item())
        for signum in (signal.SIGINT, signal.SIGTERM):
            asyncio.get_running_loop().add_signal_handler(signum, task.cancel)
        with contextlib.suppress(asyncio.CancelledError):
            await task


asyncio.run(main())
```

**Trial 1.** Ask the agent to `edit` a file in the read-only store. The tool refuses and returns a tool error. Refusals of this kind, from `write` or `edit`, are the only memory errors that an agent in a self-hosted sandbox ever receives.

**Trial 2.** Ask it to change the same file through `bash`. The command is not blocked and the local file changes. The store is unaffected, because the worker uploads nothing from a read-only directory, and the next remote change overwrites the local edit. A third guard sits on the server: the memory-store endpoints reject writes made with the session's `secret`.

**Trial 3.** Change a file in the writable store remotely, and have the agent `write` to the same file before the next sync. The call succeeds with no error, yet the store's version later replaces the agent's text. Ask the agent to read the file again and reapply its change, which is how it recovers from such a conflict.